Requests for most clients of a service that relays Claude API access to game modders succeed, but one client's always fail with `linked_billing_required`, even though they are marked for the client to pay. Anthropic requires this service to charge every model request to a customer.

The thing to check is that client's user profile, the record that represents a customer in Linked billing (a beta feature of Claude Platform OAuth). An organization that Anthropic has *limited to billing customers* can bill only profiles whose `access_type` is `passthrough`. A request that bills an `application` profile gets `linked_billing_required`.

The same limit shapes the service's roadmap. It can't use anything that is unable to bill a customer, which rules out Message Batches, Claude Managed Agents, and billable code execution. The Messages API without billable code execution and OpenAI SDK compatibility can both bill a customer.